# Worked example: flexing a growth assumption with Claude for Excel

An analyst on a Team plan wants to see how a valuation model responds to faster growth. She uses Claude for Excel, the add-in that lets Claude read and edit an open workbook, in Excel on the web.

**Preparing the file.** The change will reach several tabs, so she starts from a trusted copy of her team's workbook, as is recommended before asking Claude to edit widely.

**Ruling out unsupported routes.** Her first idea is to have Claude set up a data table of growth rates, and her second is to have it run the workbook's recalculation macro. Neither is possible, because Claude for Excel supports neither data tables nor macros and VBA operations. It can, however, update cell values while keeping formula relationships intact, so downstream cells recompute correctly.

**Making a specific request.** She says exactly what she wants changed:

> "Flex the growth rate from 5% to 10% and show me the impact on terminal value."

The prompt names the assumption, the range, and the output of interest.

**Checking the result.** Before finalizing, she reviews the changes that Claude made. She then verifies the outputs in two ways: against her organization's standards for such models, and against her own judgment of whether the movement in terminal value is plausible.

**Why she does not skip the check.** Reviewing changes is always recommended, and there is a security reason to verify as well. Testing has identified scenarios where Claude for Excel, if allowed to act without verification, can be manipulated to extract sensitive information, modify critical data, or perform destructive actions.